A solo developer tests a gardening-advice agent on a MacBook. After he attaches saved plant histories to a run, nothing happens: the session sits idle and no error event appears. Trying `mkdir` on `/mnt` gets him nowhere either.

Both symptoms share a cause. In Claude Managed Agents (beta, Claude API), a self-hosted worker places each memory store in a directory under `/mnt/memory`. The macOS root volume is read-only, so `mkdir` can't create `/mnt`. Without preparation the worker can't create the store's directory, it fails the work item, and the session stays idle with no error event.

The remedy needs administrator rights. He creates `/System/Volumes/Data/mnt/memory` on the data volume, which is writable, and makes the worker's user its owner. He then adds a line to `/etc/synthetic.conf` so that macOS creates `/mnt` as a symbolic link to `/System/Volumes/Data/mnt`.